A TypeScript backend for a travel-booking site needs Claude to pull trip details out of chat messages. The team already writes plain JSON schemas and would rather not install Zod just to get a parsed object back.

Structured outputs make Claude's response follow a JSON schema, and the TypeScript SDK has a helper for plain ones. `jsonSchemaOutputFormat()`, imported from `@anthropic-ai/sdk/helpers/json-schema`, wraps the schema for `client.messages.parse()` with no Zod installation:

```typescript
import { jsonSchemaOutputFormat } from "@anthropic-ai/sdk/helpers/json-schema";

const client = new Anthropic();

const response = await client.messages.parse({
  model: "claude-opus-5-6",
  max_tokens: 1024,
  messages: [{ role: "user", content: "Extract the trip: one-way to Lisbon." }],
  output_config: {
    format: jsonSchemaOutputFormat({
      type: "object",
      properties: {
        city: { type: "string" },
        round_trip: { type: "boolean" }
      },
      required: ["city", "round_trip"],
      additionalProperties: false
    } as const)
  }
});

console.log(response.parsed_output);
```

The helper's return value is the `format` inside `output_config`, and the parsed result is in `response.parsed_output`.